**Q: I run the Claude Science desktop app on a remote server over an SSH tunnel. I approved the login in my browser, but the app just sits on the sign-in screen. Any workaround?**

Sign in with a code. This method is for when the Claude Science desktop app, in a browser tab or in the Windows app, doesn't continue after you approve. A remote server where the sign-in can't return through the SSH tunnel is one such case.

1. On the Claude Science sign-in screen, select **Paste code instead**, then **Open on web**.
2. Approve access in the browser, and copy the whole code that the page shows.
3. Paste the code into Claude Science, and select **Continue** if the sign-in doesn't proceed by itself.

The desktop app has closed: standalone access ended on December 16, 2026 (January 8, 2027 for Enterprise).